**IT admin here. I assumed the Claude Science desktop app encrypts its whole data folder on disk. Can I skip extra protection?**

Don't skip it, because only part of that local folder is encrypted. The Claude Science desktop app encrypts sign-in tokens and the credentials that members store for compute and cloud storage. Everything else in the folder, such as conversation history, project files and artifacts, and saved memory, relies on operating-system permissions. Apply your full-disk encryption and device management policies to it. Access to the standalone app ended on December 16, 2026 (January 8, 2027 for Enterprise) and Claude Science is now in Claude, but saved work wasn't deleted.